A marketing agency's operations developer gets a puzzling ticket: Claude keeps answering in a campaign channel, although her nightly check shows `"enabled": false` for it. The channel is shared between the creative workspace and the sales workspace in the agency's Slack Enterprise Grid, and her check looks only at the creative side.

Her data comes from the Claude Tag API, a beta for Claude Enterprise organizations that reports which settings apply in a Slack channel and where each comes from. In a channel shared across Grid workspaces, Claude can be on because it is turned on for the same channel under another workspace. One workspace's result therefore can't prove that Claude is off. She should extend the check to the same channel under each workspace that shares it, and also try the Grid's ID when looking the channel up.